Traffic from a customer who serves Claude onward splits in two under the Enterprise Frontier Safeguards (EFS) rules. Requests from that customer's own customers count collectively as a single customer without EFS and use the workspace without EFS. Internal-use requests travel through a workspace that has EFS on, under a profile that onboarding created solely for that purpose. The platform keeps the streams apart with two user profiles and a record of what each one is for.